A freelance web developer named Mei keeps a written inventory of every tool she adds to a client's setup, noting what parts it has and what address it talks to. Her newest client, a language school, wants to work with its website overlays and embedded forms from Claude.

For the Pop Ups & Forms - Poptin plugin in the Claude marketplace, her entry has three items. The first is a connector named Poptin Popups and Forms, which connects to `mcp.popt.in`. The other two are skills, each covering one kind of task. `analyze-poptin-popups-and-forms` reviews performance and rankings using the connected Poptin account. `manage-poptin-popups` inspects and manages existing popups and embedded forms. Mei records `mcp.popt.in` as the address and lists both skills under the plugin's name.